**The one event where prompt and agent hooks differ**

`PermissionRequest` is the single Claude Code hook event that accepts a prompt-based hook but not a subagent-backed one. Someone converting a handler from `type: "prompt"` to the tool-using variety can keep it on any other event the prompt version ran on, because event support is otherwise identical. That tool-using variety is the agent hook, `type: "agent"`, an experimental feature whose behavior and configuration may change.